Two apps from one publisher, a crossword helper and an anagram solver, were registered together so both could call Claude without a key. The anagram solver is being discontinued, and a developer proposes shutting off its access in the Claude Console today and reversing that if complaints arrive.

That plan misreads revocation. Both apps use App Attest through Claude for Foundation Models (Swift, beta, OS 27 betas) under one app integration, and revoking the integration is the way to stop a retired or compromised app. It covers every bundle ID in the integration, so the crossword helper would be cut off as well. Tokens already issued are revoked, and devices can't request new ones. The action is permanent. To bring the crossword helper back, the publisher would create a new app integration and update the app to pass the new client ID to `.appAttest(clientID:)`.